`com.anthropic.core.JsonValue` is the Anthropic Java SDK type used to reach the `id` of a Claude Managed Agents session event. Session events come in variants such as agent message, tool use and idle status, and `id` is common to all of them. To read it, take the event's raw value from `_json()`, view it with `asObject()` as a map of `JsonValue` entries, and convert the `"id"` entry with `asStringOrThrow()`. Here `event` is an item from the beta session event list or stream.

```java
import com.anthropic.core.JsonValue;
import java.util.Map;
import java.util.Optional;

Optional<Map<String, JsonValue>> obj = event._json().orElseThrow().asObject();
String id = obj.orElseThrow().get("id").asStringOrThrow();
```